**The computer use system prompt**

The computer use system prompt is generated by the Claude API whenever a request includes the computer use tool. It resembles the tool use system prompt but begins:

> You have access to a set of functions you can use to answer the user’s question. This includes access to a sandboxed computing environment. You do NOT currently have the ability to inspect files or interact with external resources, except by invoking the below functions.

Text you send in the `system` parameter is still respected and goes into the combined system prompt.